**Q: I'm new to hookify and trying to learn from the examples. I assumed the `require-tests-run` rule would be a JSON file. Is that right?**

No, it is a markdown file. The hookify plugin, from Anthropic's claude-plugins-official repository, defines rules in markdown with YAML frontmatter, the block of settings between two `---` lines at the top. For the `require-tests-run` example, the frontmatter sets the name, the enabled flag, the event and the action, followed by a `conditions` list:

```markdown
---
name: require-tests-run
enabled: false
event: stop
action: block
conditions:
  - field: transcript
    operator: not_contains
    pattern: npm test|pytest|cargo test
---

**Tests not detected in transcript!**
```

Everything below the closing `---` is the markdown body, which is the message shown when the rule matches. Only the message's first line appears here.